A build engineer who maintains his team's container images inspects Claude Code after an upgrade. He expected the command to run a JavaScript bundle, and instead it launches a platform-specific executable. He wants to know whether this is intended and where the executable comes from.

It is intended. Claude Code 2.1.113 changed the CLI, the command-line program, to spawn a native Claude Code binary instead of bundled JavaScript. The binary is delivered through a per-platform optional dependency, so the piece that arrives depends on the platform being installed to.

When checking an image on 2.1.113 or later, he should therefore look for that optional dependency, since it supplies the binary that the CLI spawns. Anthropic's README also notes that installation via npm is deprecated.